**An Enterprise Grid channel whose workspaces use different Claude organizations**

Two workspaces in the same Slack Enterprise Grid can share a channel while each is connected to a different Claude organization. Claude doesn't answer requests in a channel set up that way. A person who mentions `@Claude` there gets an explanation from Claude Tag, Claude's Slack app, reading "This channel is shared among several Claude workspaces, so Claude cannot respond here".